One SDK-hosted MCP server may need a different tool-call time limit from the one in `MCP_TOOL_TIMEOUT`. Release 0.3.248 of the Claude Agent SDK for TypeScript made that possible with a limit defined on the server itself, which takes precedence over `MCP_TOOL_TIMEOUT` for that server's tool calls. The limit is the `timeout` property passed to `createSdkMcpServer`, as in `createSdkMcpServer({ timeout })`.